**`repo-scout`**

`repo-scout` is the helper agent in the Champion Kit plugin for Claude Code. Five commands hand their reading to it: `maturity`, `patterns`, `hackathon`, `climb` and `faq`. It can only read files, since it has no shell and no file-editing tools. Its reach is the repo plus files the user approved, such as a git history export or transcripts the user chose to share. What it reports is restricted to counts, citations and words from fixed lists.